**Counting the wrong thing**

Jun, a backend developer, tallies how many messages her team sends to Claude each day. She hopes the tally will explain the usage bill and warn her before a rate limit kicks in, but the message count doesn't line up neatly with either one.

Claude usage is measured in tokens. The token is the unit of measurement in both of Jun's cases: when monitoring a usage bill and when wondering when a rate limit will kick in. Her tracking should therefore be framed in tokens. To learn what a token is and how to predict how many a piece of text will use, she can open "Tokens: why some inputs cost more than others" in the "Going deeper" part of Claude Academy's "How AI works" collection.